Testers of Mei's tutoring app complain that the screen stays blank and then a long answer appears all at once. Her backend follows one thread of an agent session and shows each event only after it is finished.

Mei is using Stream Session Thread Events, a beta Managed Agents endpoint of the Claude API, and it has an optional query parameter for this case: `event_deltas[]`, an array of `BetaManagedAgentsDeltaType`. With it set, the connection also receives streaming deltas, named `event_start` and `event_delta`, while an event is being produced and before that event arrives. The deltas are best-effort, and the final event, when produced, holds the complete content.

```bash
curl -g "https://api.anthropic.com/v1/sessions/$SESSION_ID/threads/$THREAD_ID/stream?event_deltas[]=agent.message" \
    -H 'anthropic-version: 2026-10-21' \
    -H 'anthropic-beta: managed-agents-2026-04-01' \
    -H "Authorization: Bearer $ANTHROPIC_API_KEY"
```

The `-g` flag keeps curl from treating the brackets as a pattern.